A regional gym chain's marketing coordinator has written emails for lapsed members, and her manager asks what numbers would count as success. She has no targets to offer.

The email-sequence skill in Anthropic's Marketing plugin (in the GitHub repository anthropics/knowledge-work-plugins) addresses this gap. When someone runs `/email-sequence`, the skill tells Claude to provide expected performance benchmarks based on the sequence type, so the user can set targets. Its benchmark table covers four metrics: open rate, click-through rate, conversion rate and unsubscribe rate. It gives ranges for four sequence types: onboarding, lead nurture, re-engagement and win-back.

The ranges are not fixed for every business. The skill instructs Claude to adjust them for industry and audience if the user has provided that context. The coordinator should therefore mention that she works in fitness and that the recipients are former members.